**Reading a declined sign-in's URL**

A user who turns down an app in Sign in with Claude (beta) still comes back to that app, with a URL like this:

```text
https://app.example.com/claude/callback?error=access_denied&error_description=the+user+declined+the+request&iss=https%3A%2F%2Fidentity.anthropic.com%2Fusers&state=RANDOM_STATE
```

Compare it with an approval and half the picture is unchanged, since `auth.claude.com` includes `iss` and `state` both times. What differs is the result. An approved request would have carried a one-time `code`, whereas this one reports the outcome through `error` and `error_description`.